Tomás, an Owner at a radiology software vendor on Claude Enterprise, checks the **Organization settings > Data and privacy** page to learn when his team can start Claude Code work in the cloud. He finds no end time, only the message **Cloud features aren't available yet**.

The message appears in the **Unified HIPAA configuration** row when an organization with Zero Data Retention for Claude Code applies that configuration, the setting for organizations handling protected health information under a Business Associate Agreement with Anthropic. Applying it ends Zero Data Retention irreversibly, and Anthropic turns it off automatically, usually about an hour after applying. Until then, cloud sessions, cloud scheduled tasks, and Remote Control stay unavailable. Tomás should start turning features on once the message is gone. If it's still there a day after applying, he contacts the company's Anthropic account team.